**PEP 508 specifiers, `requires-python` and `uv lock --script` in Agent Skills**

PEP 508 specifiers, `requires-python` and `uv lock --script` are three controls for a Python script in an Agent Skill that declares dependencies with PEP 723 inline metadata, a commented TOML block. A PEP 508 specifier pins a dependency's version. `requires-python` constrains which Python version is used. `uv lock --script` creates a lockfile, giving full reproducibility.

```python
# /// script
# dependencies = [
#   "beautifulsoup4>=4.12,<5",
# ]
# ///
```